**How to roll out custom roles on the Claude Enterprise plan**

Custom roles are sets of permissions that control which features members can access, and they are available to Enterprise plan organizations. You can follow these steps if you are an Owner, a Primary Owner, or a member whose custom role sets Identity & Access to "Can manage."

1. **Confirm the features are on for the organization.** An Owner or Primary Owner switches each feature on or off organization-wide. That toggle is the main switch, so a custom role cannot grant a feature that is disabled there.
2. **Create the custom roles.** Go to Organization settings > Roles and define the permissions each role contains.
3. **Assign the roles to groups.** Custom roles work alongside groups, and members receive the roles assigned to their groups.
4. **Set each member's role to "Custom."** From then on, the custom roles assigned to the member's groups govern their access entirely. Skipping this step leaves the member unaffected, because anyone with the User, Admin, or Owner role gets permissions from that role alone.

**If you use SCIM directory sync with group mappings:** step 4 needs extra care, because the sync owns each member's role once both are enabled. Suppose you set a member to "Custom" before group mappings were turned on. At the next full sync, that member goes back to their mapped role. The exception is a member who belongs to an identity provider (IdP) group mapped to "Custom," who keeps the setting.